**Collector authentication**, when set to **Reuse the inference credential** in the Enterprise Admin Console, makes Claude Code send a token to the organization's OpenTelemetry collector. With in-app Workforce Identity or Entra ID sign-in, where Claude Code itself signs developers in to the cloud provider, Claude Code 2.1.345 and later sends the developer's Google Cloud or Azure access token. The collector receives no token while developers use their own credentials.